**Combining `output_config.format` and `thinking` in one request**

`output_config.format` is compatible with `thinking` in the Claude API. When both are set, the response divides the work between block types. The text block holds the JSON and nothing else, which leaves it no space for working notes or explanation. Thinking is therefore the place where Claude works out the answer.